**External Storage in the Admin API beta**

External Storage was added to the Admin API beta by version 1.13.0 of the Anthropic TypeScript SDK on 2026-11-23. The addition went into the beta part of the Admin API. Webhook events accompanied it, for two situations: when external storage fails and when it recovers.